**Giving clearing and compaction different firing points**

An agent builder on the Claude API might want old tool results cleared at one context size and the conversation summarized at another. Each edit in the `context_management` `"edits"` array carries its own threshold, measured in input tokens, so this is possible. The Claude Cookbook's Python demo, run with the betas `context-management-2025-06-27` and `compact-2026-01-12`, used 200,000 for the `clear_tool_uses_20250919` edit and 180,000 for the `compact_20260112` edit, values picked for demonstration only. The setting that holds the threshold is `trigger`, with the same shape on either edit:

```python
"trigger": {"type": "input_tokens", "value": 180_000}
```